`user_profile.enforcement_action_resolved` has two triggers in the Claude API's organization webhooks beta: Anthropic resolves an enforcement action (a restriction or ban on a user profile), or the action's `expires_at` time passes. Either way, the action has ended. A third way for an action to end isn't covered, because deleting a profile ends its open actions without this event. Delivery isn't live, so Anthropic doesn't send the event at present.